A freelance developer built a help feature into a bike-rental company's Android app. Support works when riders open it from the home screen but misbehaves when they reach it from the trip-history screen, and he cannot see why.

His app uses the Zoom Contact Center Android SDK, and the symptom matches an entry in the Android troubleshooting guide of the Zoom plugin, a partner-built Claude plugin in the anthropics/knowledge-work-plugins repository. Under the heading "SDK Works Inconsistently Across Screens", the guide names one cause: the SDK was initialized too late.

The fix it gives is to initialize the SDK in `Application.onCreate`, the `onCreate` method of the app's `Application` class. So the developer finds where his initialization call currently runs, moves it into `Application.onCreate`, and then retests the help feature from both screens.